Grace supports customers who use her mapping integration with Claude Code. Its usage notes run about 3,000 characters. Most customers get the full notes through to Claude, but one on an older install appears to lose the final third.

The integration is a Model Context Protocol (MCP) server, and the notes are its server instructions. Claude Code cuts these at a default limit that depends on the version. From v2.1.296, the shorter limit, covering server instructions and descriptions of tools that load upfront, is 4,096 characters. Before v2.1.296 it was 2,048 characters.

An earlier difference affects tool descriptions. Before v2.1.295, the shorter limit applied to every tool description, including one loaded through tool search, the feature that defers tool definitions. Such descriptions now get 16,384 characters by default. Grace's customer can update to v2.1.296 or later, and she can move critical details to the start.